A Claude Enterprise organization that had made no choice about scanning before October 2, 2026 has its new skills and plugins scanned by default. Three setups are outside the feature's reach: HIPAA configurations, zero data retention (ZDR), and customer-managed encryption keys (CMEK). The feature with this default and these exclusions is skill and plugin security scanning.